**My cleanup job waits for the session to leave `running` after an error**

*Our worker sees `session.error` on the event stream and then polls until the status changes. With async tools on, it sometimes keeps polling. Is the status lagging?*

The status is accurate. In a Claude Managed Agents (beta) session with async tools, many errors stop the agent but leave its scripts open, and while scripts are open the session is expected to stay `running`, even after a `session.error` event.

Your worker shouldn't treat the error as proof that everything has ended. If you want those open scripts finished, interrupt the agent with a `user.interrupt` event, which is the way to end them.